Order in time settles a clash between a Claude Tag API write and a permitted manual edit in claude.ai or Slack: the more recent one takes effect. A developer using this beta API, which is limited to Claude Enterprise organizations, can therefore see stored values overwritten by people. How much is exposed depends on Claude Tag read-only mode. When it's off, every setting and Bundle attachment is replaceable, and when it's on, API-set values can still be replaced by the changes that the mode allows.